**Exit code 2 and denying a tool call**

Exit code 2 is how a tool call gets denied in Claude Code before it runs: a handler on the `PreToolUse` event can examine any call and exit with that code to refuse it. Blocking commands this way is one of several jobs that should happen deterministically, alongside linting after an edit and sending a Slack post when work completes. For all of these, Anthropic's "Steering Claude Code" article (June 18, 2026) recommended using hooks.